Before building on attestation events or current control results from claude.ai's Security posture page, a developer has four things to confirm. Is the plan Claude Enterprise? Has Security posture been made available to the organization? Did the parent organization enable the Compliance API? Does a Compliance Access Key hold the right scope, meaning `read:compliance_activities` for the Activity Feed, `read:compliance_org_data` for the endpoint, or `read:org_audit` for both? The first three are the availability conditions for Security posture in the Compliance API, and the key is a separate requirement.